# Worked Example: Watching Spend in a Claude Code Session on an API Key

A developer runs Claude Code with an API key on Bedrock. The same terms apply to keys from the Console, Vertex or Microsoft Foundry: usage is pay-as-you-go, billed per token to that account, with no hard stop. No limit message will end her session, and the account is charged for all it uses.

She starts on Opus to track down a difficult bug. Over a long session Claude reads twenty files and produces fifteen diffs. She checks the bill so far:

```
/cost
```

With an API key, `/cost` shows the running spend for the current session. Her recent prompts were short, yet each one still added to the total, and the makeup of a turn explains why. Claude Code sends three things to the model each time:

1. Every previous message in the session.
2. Project context, meaning `CLAUDE.md` and any files Claude has read.
3. The new prompt.

The first item grows the fastest. All twenty files and fifteen diffs travel with each later message, and this accumulation is the origin of both cost and context limits.

With the cause of the bug found, the fix is a light, well-scoped change. She runs `/model` and switches to Sonnet, which is fast, capable and cost-efficient for such tasks. Changing models mid-session keeps the conversation, so the diagnosis from Opus is still there. This follows the common pattern of planning with Opus and executing with Sonnet.

The last steps are a rename and a few log lines. She switches to Haiku, the fastest and cheapest option, which suits mechanical work of that kind.